An automated test for a pub-quiz app fails now and then. It asserts that the first block in Claude's streamed reply has the type `thinking`, because the app asks `claude-opus-5-6` for a summary of its reasoning with `thinking={"type": "adaptive", "display": "summarized"}`. On the failing runs, the first block is `text`.

The test is wrong, and the Claude API is behaving as designed. When streaming thinking summaries, the thinking block is optional: Claude can skip thinking altogether, and the stream then opens directly with the answer text. Requesting a summary does not guarantee one.

The assertion should accept either opening. In the Python SDK, the app reacts to whichever type `content_block_start` reports:

```python
for event in stream:  # from client.messages.stream(...)
    if event.type == "content_block_start":
        print(f"\n[{event.content_block.type}]")
```

The quiz screen should likewise create its reasoning area only when a `thinking` block starts.